**My catch block for `UnsupportedMCPValueError` never fires around `toolRunner()`**

*One of my MCP server's tools returns a resource link, which I know the Claude API doesn't support. I wrapped the runner call expecting the exception, and nothing was caught. Bug in the Anthropic TypeScript SDK?*

That is the intended behavior. For tools built with the beta helper `mcpTools()`, which converts Model Context Protocol (MCP) tools for the Claude API, an unsupported return value doesn't raise `UnsupportedMCPValueError`. `anthropic.beta.messages.toolRunner()` sends Claude a tool result with `is_error: true` in its place. This covers resource links and unsupported MIME types alike.

The exception that you were waiting for belongs to two other helpers, `mcpMessages()` and `mcpResourceToContent()`, which do throw it on those same values.